**Compare config across levels**, on the Config page of Claude for Government, shows every setting side by side across the full chain: the Anthropic default, the tenant, tenant-wide group settings, the organization, and organization group settings. Typing a name into the search box above the table shows which settings apply to that person. Selecting a row shows how that setting's final value was reached.